The owner of a restaurant-reservation chatbot on the Claude API says she would release a new prompt for a three-point gain. Her eval's baseline is 80% against a ceiling of 100%, and its noise floor, the half-width of the paired-difference 95% confidence interval, is about ±7 points. Is the eval good enough for her decision?

Put the noise floor next to two numbers. The first is headroom, the ceiling minus the baseline, which is 20 points here. The second is the smallest improvement she would actually ship on, three points. If the noise floor exceeds either one, the eval lacks the resolution for the decision.

Seven is under 20 but over three, so this eval falls short. State that plainly now, with the numbers, and consider remedies such as more reps or more cases before paying for tuning rounds.